**We turned on the sandbox for Code sessions in Claude Desktop, so everything in a session is confined to our allowlists now, right?**

No. The sandbox limits shell commands, and four kinds of things run outside it even on machines where it works: hooks that run a command, local (stdio) MCP servers, Claude Code mods, and other processes that Claude Code starts.

Each of them can get past all three of your keys. They can contact hosts missing from `allowedEgressHosts`, the network allowlist. They can modify files beyond the folders in `allowedWorkspaceFolders`. They can also read files that `blockReadsOutsideWorkingDirectories` hides from shell commands. To narrow the exposure, turn off user hooks, stop user-installed mods from loading, and set `isLocalDevMcpEnabled` to `false`.